Moving from a mainframe to the cloud involves three conversions in Anthropic's financial services guide to building autonomous AI agents. Datasets are mapped to Amazon Simple Storage Service (Amazon S3), legacy transaction systems become containerized microservices, and batch jobs turn into workflows. Claude agents carry out these steps by working with the AWS Mainframe Modernization service.